The operations lead of an online bicycle shop asks two questions before adopting a hosted assistant: how does it reach the shop's inventory and pricing systems, and can it change a price without anyone agreeing? In the Managed Agents version of the merchant agent from the anthropics/commerce-agents repository, the agent is hosted by Anthropic, but the back-office systems stay behind an MCP server that the business hosts on its own infrastructure.

The hosted agent calls that server with MCP over HTTPS, using a credential taken from a vault. It sees what the server returns for each call and nothing else. On the second question, the server stages every change, which means it records a proposal, and it applies a staged change only once the platform's approval prompt has been answered.